**Comparison: the three claude-for-manufacturing skills that also read raw exports**

In the claude-for-manufacturing plugin, data-dependent skills read the consolidated dataset, the joined workbook from `data-consolidate`, instead of the raw sources. The dataset's contract names three skills that also open a raw export, and describes both the default and these additions as deliberate.

| Skill | Raw export read | Reason |
|---|---|---|
| `root-cause-capa` | Historian export and quality export | Sensor traces, and values as recorded |
| `ncr-writeup` | Quality export | Values as recorded |
| `daily-production-report` | Plan, output and downtime exports | Rows at their native grain |

`root-cause-capa` and `ncr-writeup` go to the quality export because the dataset is not authoritative for a value as recorded, as opposed to a value as normalized. The normalization ladder rewrites keys, and the joined view may have placed a row in a mismatch class. A computed control chart needs each measurement just as the gage wrote it.

`daily-production-report` is a different case. The dataset is its primary input, and the exports are read alongside. The contract says this is not a second opinion, since the two supply different things: the dataset gives the freshness picture and the classified mismatches, and the exports give rows at native grain.

One precedence rule applies whenever a skill reads both. The dataset wins on identity, meaning which part, work order, lot or asset, because its keys have been normalized and its mismatches classified. Trusting an export's unnormalized key would silently reintroduce the drift `data-consolidate` had resolved. The raw export wins on the measured value, meaning the sensor reading or inspection measurement, because that is the value as recorded.